**Prerequisites for the MCP skills extension? Anything version-specific?**

The only dependency is the base Resources primitive of the Model Context Protocol (MCP). The Skills Extension, SEP-2640 (created 2026-04-23), requires nothing else in order to serve Agent Skills. One detail does vary with the protocol version: in versions 2026-07-28 and later, the results of `skills/list`, the method that enumerates a server's skills, additionally carry the base protocol's list-caching attributes defined in SEP-2549. Since SEP-2640 has Final status and preserves the design as it was accepted, look to the current MCP specification and its changelog for any change made afterward.